Someone who wants to fork or adapt Anthropic's plugin for financial advisors can learn how it is built, and which design rules to keep, from CONTRIBUTING.md. That file also states the CLA requirement, should a pull request ever be reviewed. A person who finds a security vulnerability turns to SECURITY.md for how to report it. Both files are in `anthropics/claude-for-financial-advisors`, the Claude for Financial Advisors repository, which Anthropic says it does not actively monitor.